A retired teacher has just moved to a new town, and she needs help with a few jobs around the house. She doesn't know who works in her area or what the going rate is, and she would like to ask Claude.

The listing that fits is Taskrabbit Booking Assistance, found on the Claude marketplace at claude.com/marketplace/plugins/taskrabbit. Its tagline is "Find & book local Taskrabbit services near you". The listing is a Taskrabbit MCP connector, an add-on that gives Claude tools for Taskrabbit's services, and it lets Claude check service availability and pricing in the user's location. Those are her two unknowns: whether a service is offered where she now lives, and what it costs there. To set it up, she opens the marketplace page and selects "Add to Claude".